Cloning an item in Pushwoosh from an AI client is covered by tools named for the item in question: `clone_push_preset` and `clone_line_preset` for presets, `clone_email_template` for email templates, `clone_rich_media` for rich media, `clone_journeys` for journeys and `clone_filter` for filters. These six tools are among those offered by Pushwoosh ManyMoney, a plugin listed in the Claude marketplace.